**Allow entries and three destinations beyond their reach in Claude Tag**

An allow entry is a Claude Tag domain entry with the action `{"type": "allow"}`, added to a Bundle through the Claude Tag API (beta, Claude Enterprise organizations only). In an environment that Anthropic hosts, it can't give Claude access to:

- a private network address;
- a protocol other than HTTP, such as SSH;
- HTTPS on any port except 443.

Listing another port number in the entry's `ports` field doesn't make HTTPS reachable on that port in such an environment.